A developer ports a subtitle-translation pipeline to Claude in Microsoft Foundry. The pipeline has a home-made throttle that reads remaining capacity from each response and slows down as the number falls. After the move, the value is always missing.

Foundry does not include Anthropic's standard rate limit headers in its responses. Nine headers are absent:

- `anthropic-ratelimit-tokens-limit`, `anthropic-ratelimit-tokens-remaining`, `anthropic-ratelimit-tokens-reset`
- `anthropic-ratelimit-input-tokens-limit`, `anthropic-ratelimit-input-tokens-remaining`, `anthropic-ratelimit-input-tokens-reset`
- `anthropic-ratelimit-output-tokens-limit`, `anthropic-ratelimit-output-tokens-remaining`, `anthropic-ratelimit-output-tokens-reset`

A throttle built on any of these has no data to work with on Foundry. Rate limiting there is managed through Azure's monitoring tools; Azure Monitor, for instance, tracks API usage, latency and error rates. The developer removes the header-reading code and adds exponential backoff with retries for `429 Too Many Requests`, the error Foundry returns when the rate limit is exceeded.